**Q: Tool output in my Compliance API chat export seems to get cut off partway. Why is that, and can I get the whole thing?**

The Claude Compliance API's Get chat messages endpoint shortens long tool content by default. `tool_result_max_chars` sets the maximum characters per tool-result text item, and `tool_use_input_max_chars` sets the maximum characters of JSON-encoded input per `tool_use` block. Both query parameters default to 10000. Anything longer is shortened, and the block's `truncated` field is set so you can detect it.

Pass -1 to disable a limit and request full content:

```
GET /v1/compliance/apps/chats/claude_chat_abc123/messages?tool_result_max_chars=-1&tool_use_input_max_chars=-1
```

Even with -1, the content is subject to any server-side maximum the endpoint enforces, so keep checking `truncated`.